A housing clinic student may need an eviction answer, a demand letter about repairs or a deposit, a motion to stay execution or discovery requests. An immigration clinic student may instead need a client declaration, a country conditions summary, a FOIA request, a motion to continue, a motion to change venue or the narrative for an I-589 asylum application. All ten documents appear in the common template set described by the draft skill in the legal-clinic plugin of Anthropic's claude-for-legal repository.